`betafallback.BetaRefusalFallbackMiddleware`, the Anthropic Go SDK's client-side refusal fallback middleware, is order-sensitive when the client uses a `bedrock.With...` or `vertex.With...` option. It must be passed to `anthropic.NewClient` before that option. Placed after the option, or attached to a single call, it silently does nothing.

```go
client := anthropic.NewClient(
    option.WithMiddleware(betafallback.BetaRefusalFallbackMiddleware(...)), // first
    // then the bedrock.With... or vertex.With... option
)
```

The `...` in the call stands for the middleware's arguments.